# The life of a tool call in a Managed Agents client (TypeScript)

Claude Managed Agents, reached through `client.beta.sessions` in the TypeScript SDK, reports an agent's tool calls as session events. Anthropic's reference custom tool loop (a client loop that needs `@anthropic-ai/sdk` 1.19.0 or later) records three kinds: `agent.custom_tool_use`, `agent.tool_use` and `agent.mcp_tool_use`. One union type covers them:

```typescript
type ToolCall =
  | Anthropic.Beta.Sessions.BetaManagedAgentsAgentCustomToolUseEvent
  | Anthropic.Beta.Sessions.BetaManagedAgentsAgentToolUseEvent
  | Anthropic.Beta.Sessions.BetaManagedAgentsAgentMCPToolUseEvent;
```

The same namespace holds `BetaManagedAgentsEventParams` for events the client sends and `BetaManagedAgentsStreamSessionEvents` for events it receives on the stream.

For each recorded call, the loop looks up the state it has tracked from later events. If there is none, it uses the `evaluated_permission` on the call itself. A value of `ask` leads to a confirmation prompt whichever of the three kinds the call is. The client executes only an `agent.custom_tool_use` call whose value is `allow`. Denied and closed calls need nothing, and a custom call with some other permission value produces an error and is never run.

Two outgoing events carry the answers. A decision on a paused call is a `user.tool_confirmation`, whose `tool_use_id` is the `id` of the tool use event and whose `result` is `"allow"` or `"deny"`. A custom tool's output is a `user.custom_tool_result` with `custom_tool_use_id`, a `content` array holding a text block, and `is_error`. When the tool throws, the loop sends `Tool failed: ...` with `is_error: true`, and when the text is empty it sends `"(no output)"`.

A call becomes closed when its result event appears, and each result names its call through a different field:

| Result event | Matching field |
|---|---|
| `user.custom_tool_result` | `custom_tool_use_id` |
| `agent.tool_result` | `tool_use_id` |
| `agent.mcp_tool_result` | `mcp_tool_use_id` |